To build a status feed for a subtitle-checking agent, a developer planned to look ahead in each response and treat a thinking block as displayable only when a tool call followed it. The fear was that reasoning would leak onto the editor's screen next to the short notes.

The Messages API makes that look-ahead unnecessary. With `thinking.display` set to `"updates"` on a supported model such as `claude-opus-5-5`, Claude's reasoning blocks come back empty. Only progress updates, the notes written between tool calls on what Claude found and what it does next, receive text. The rule shrinks to one test: show every thinking block that has text.

```python
for block in response.content:
    match block.type:
        case "thinking" if block.thinking:
            print(f"Update: {block.thinking}")
```

This Python check depends on that display value, which is in beta and needs the `thinking-display-updates-2026-08-18` beta on each request.